**Q: Is it right that Anthropic uses a single copy of its analytics skill for Slack, the IDE and everything else, instead of one version per tool?**

That's right. Anthropic's data team holds that the same skill must give the same answer in Slack, in the IDE, in a dashboard tool and in standalone agent sessions. Its June 3, 2026 article describes one canonical source, the data repo, with changes synced automatically. On merge, the skill syncs to a plugin marketplace for IDE users and to cloud-storage blobs for hosted apps that read a single file, and it is served directly as resources over MCP. The team also designed for portability from the start, avoiding hardcoded repo paths and surface-specific namespaces.